Ending a turn is one of the ordinary things Claude does while async tool calls are running on the Claude Messages API. An async call is a tool call that the application has answered with a `tool_result` carrying `status: "running"`, with the real outcome to come later. Claude might stop to report on one call that has finished while another is still going, or to answer the user. The response has `stop_reason: "end_turn"` and no tool call. This is a normal part of the conversation, and the work isn't over.